**The TDengine IDMP Plugin for Claude**

The IDMP Plugin is a listing in the Claude plugin marketplace. Its description calls it a "TDengine IDMP plugin with packaged skills for discovery, schema inspection, and safe operational workflows." The skills are the named parts that come packaged in the plugin, and each one is assigned to a particular area of IDMP work.

Six skills appear under what the plugin includes: `idmp-ai`, `idmp-analysis`, `idmp-annotation`, `idmp-attribute`, `idmp-dashboard` and `idmp-data`. Every name begins with the prefix `idmp-`, and the word after the prefix gives the area that the skill covers.

Two of the six illustrate how far apart those areas can be. The `idmp-ai` skill deals with AI in IDMP. According to the listing, it is used to confirm that AI is available and that usable data exists, to inspect chat sessions, and to generate recommended questions or panels. It can also create analyses or panels from prompts.

The `idmp-data` skill deals with import and export. It is used to inspect which root elements are exportable, to review the records of imports and exports, and to download artifacts. Its description names three flows that the skill distinguishes from one another: package export, artifact download and import.

Both skills combine looking with doing. Inspecting chat sessions and inspecting exportable root elements are ways to find out what exists, while creating a panel from a prompt and downloading an artifact are actions.